`fs.promises.writeFile` is the last of three steps that save a Claude Files API file to local disk with the TypeScript SDK. First, `client.files.download(fileId)` is awaited and yields a response. Next, `Buffer.from(await response.arrayBuffer())` turns the response body into a Node.js `Buffer`. The write comes last. The Files API is out of beta, so no beta header is sent, and SDK 0.119.0 or later is needed. Amazon Bedrock and Google Vertex AI don't offer it.

```typescript
import Anthropic from "@anthropic-ai/sdk";
import fs from "fs";

const client = new Anthropic();
const response = await client.files.download("file_011CNha8iCJcU1wXNR6q4V8w");
const content = Buffer.from(await response.arrayBuffer());
await fs.promises.writeFile("output.txt", content);
```